**Q: The Mixpanel plugin for Claude only works through the Mixpanel MCP server, right?**

No. According to its listing in the Claude marketplace, the Mixpanel plugin works with the Mixpanel MCP server or with the mixpanel-headless SDK. The MCP server is one of two supported options, and the SDK, named mixpanel-headless, is the other. The listing joins them with "or", so they are presented as alternatives. The plugin itself is a set of Mixpanel skills for AI coding agents, covering analytics, dashboards, experiments, lexicon, and tracking implementation, and it is marked "Anthropic verified".